The token budget in context awareness, the automatic feature through which Claude Sonnet 4.5 and Claude Haiku 4.5 track their remaining context, matches the context window available to the request. That window is 200k tokens on both models, so the Claude API injects this line into the system prompt:

```xml
<budget:token_budget>200000</budget:token_budget>
```

Image tokens count within these budgets. On Anthropic-operated platforms Claude Sonnet 4.5 is retired; retirement on partner-operated platforms follows each partner's schedule.